`/legal-clinic:client-intake`, `/legal-clinic:client-comms-log` and `/legal-clinic:client-letter` are the client-work commands of the legal-clinic plugin in Anthropic's Claude for Legal. The first runs a structured intake and spots issues across practice areas. The second logs a client communication in a per-case record that is append-only. The third produces routine client correspondence from templates and is backed by two skills, client-letter and plain-language-letters. As with every Claude for Legal output, a letter is a draft for attorney review.